**Q: While Claude was working on my doc in Claude Docs, I saw some lines in square brackets and one that was just "…". Did something break? Can I remove them?**

Nothing broke. Those are placeholders, which mark sections Claude hasn't written yet in a doc it's still filling in. A placeholder shows up as a line of text in square brackets, and one that has no text yet appears as an ellipsis (…).

You can handle them from the keyboard once you've selected one. Backspace deletes the selected placeholder, on both Mac and Windows. Return on a Mac, or Enter on Windows, adds a new line below it.